**Our company has two Claude Enterprise organizations. Can I reuse the first one's admin key and just swap the org ID to manage Claude Tag in the second?**

That won't work, because the ID and the key have to match. For Claude Tag (beta, Claude Enterprise only), the Anthropic Terraform provider takes the organization's ID in the provider block's `organization_id` argument, and it needs an Enterprise Admin API key issued for that same organization. A check called the organization pin stops the provider when the key belongs to a different one.

To get the second ID, make that organization the active one in claude.ai, open **Settings > Account**, and copy the value labeled **Organization ID**. Pair it with an Enterprise Admin API key from that organization.